Two separate billing arrangements exist while a migration is under way, because the Anthropic organization you're leaving continues with the billing it has today. Both organizations may handle requests at the same time, so one application can move while the others keep running where they are. That parallel operation is possible since the existing organization and the newly provisioned Claude Platform on AWS organization don't depend on each other.